Remote session endpoints in Anthropic's Compliance API serve transcripts of sessions that run in the cloud, but they return a Claude Code cloud session under one condition only: the session belongs to a project in the new projects experience. A Claude Code cloud session is one that runs on cloud infrastructure instead of the user's machine. Outside that condition, the Compliance API does not include it.